`contact-actions` is a skill in the Common Room plugin for Claude that builds an audience from named contacts, a segment, a filter or a signal. It adds exclusions and previews the count and a sample. With one approval, it enrolls the contacts in a sequence or campaign, adds them to a call list, or exports them to the CRM. It then reports results per contact, with fixes for failures. A workspace admin must have turned on sequence enrollment, call lists and CRM export.